Dana already continues her laptop's Claude Code sessions from her phone, and she asks her platform team why the company needs anything more to run sessions on its own hardware.

What Dana uses is Remote Control, which lets developers continue sessions running on their own machines from a phone or browser. It has two limits. A Remote Control session ends when that machine stops running the session, and it is tied to the user who ran `claude`. Claude Code self-hosted environments are a different feature: sessions run on shared infrastructure that the organization's platform team operates, and any user can use them. Dana's setup depends on her laptop and belongs to her alone, whereas a self-hosted environment is infrastructure the platform team runs for use across the organization.